Sometimes Python code has to hand one particular key to its Claude API client instead of letting the client look up credentials in the environment. The Anthropic Python SDK supports this through a constructor argument named `api_key`, which takes the key as a string. Developers should reserve this explicit form for situations where injecting that specific key is a requirement.

```python
import anthropic

# Only when a specific key must be injected
client = anthropic.Anthropic(api_key="your-api-key")
```